**The `mcp-proxy` listener on `:8080`**

The `mcp-proxy` container accepts connections on `:8080` using plain WebSocket. TLS is still negotiated, but inside the WebSocket stream: this inner TLS handshake uses your server certificate. For MCP tunnels on Claude Platform (research preview), Anthropic checks that handshake against the CA (certificate authority) you registered in the Claude Console. In the manual Docker Compose flow, you generate both that CA and the server certificate yourself.